**Actually restricting a Claude Agent SDK agent's tools**

Listing only the tools you want does not take the others away from a Claude Agent SDK agent. According to the Claude Cookbook's observability agent notebook of September 12, 2025, a Python agent whose `ClaudeAgentOptions` has only `allowed_tools` keeps access to unlisted tools such as Bash, because that field affects permission prompting and leaves availability unchanged. To remove tools, name them in `disallowed_tools`:

```python
from claude_agent_sdk import ClaudeAgentOptions

options = ClaudeAgentOptions(
    model="claude-opus-5-5",
    allowed_tools=["mcp__github"],  # permission prompting
    disallowed_tools=["Bash", "Agent", "WebSearch", "WebFetch"],  # restriction
)
```